A wine-pairing app's agent keeps quoting one unreliable discussion forum, and the developer has been stripping those citations out after each answer. Claude Managed Agents can keep the host away from the agent in the first place. On the tool's entry in the `configs` array of `agent_toolset_20260401`, the prebuilt toolset, set `blocked_domains` (hosts the tool never reaches) or `allowed_domains` (the only hosts it reaches). These lists hold whatever the environment type.

```json
{
  "type": "agent_toolset_20260401",
  "default_config": { "permission_policy": { "type": "auto" } },
  "configs": [
    {
      "type": "web_search",
      "name": "web_search",
      "enabled": true,
      "blocked_domains": ["forum.example.com"]
    },
    { "name": "web_fetch", "enabled": false }
  ]
}
```

An entry takes one list or the other and must never carry both. If the team later prefers a short set of trusted wine references, it replaces `blocked_domains` with `allowed_domains` on that entry. The same two fields work on a `web_fetch` entry.